**Sign out everywhere** is an action on the Members page of claude.ai organization settings. When a device is lost or stolen and no Admin API key exists yet, a Claude Enterprise owner can use it in place of looking up the member and calling the beta endpoint `POST /v1/organizations/users/{user_id}/sign_out`. The action is not usable on the owner's own account; owners end their own sessions from their account settings in claude.ai.